**Q: My manager wants one line per month: how many Zoom meetings, how many minutes, how many people. What's the simplest call for that?**

The daily report covers it. In the partner-built Zoom plugin's minutes-calculation guide (anthropics/knowledge-work-plugins), `getDailyUsageSummary(year, month)` calls `GET https://api.zoom.us/v2/report/daily` with `year` and `month` parameters and a Bearer access token. It walks the `dates` array in the response and adds up each entry's `meetings`, `meeting_minutes` and `participants` fields. Alongside the three totals, the function returns the period and the untouched `dates` array as `dailyBreakdown`.

```javascript
const summary = response.data.dates.reduce((acc, day) => {
  acc.totalMeetings += day.meetings;
  acc.totalMinutes += day.meeting_minutes;
  acc.totalParticipants += day.participants;
  return acc;
}, { totalMeetings: 0, totalMinutes: 0, totalParticipants: 0 });
```